Twenty-four tools are listed for the server that connects Claude to a Fastmail account. Seven relate to email, six to calendars, four to contacts and five to notes, while `list_identities` and `set_memo` make up the remaining two. This is the tool set of the Fastmail MCP server, found in the Claude marketplace and built on MCP, an open standard that links AI clients with external data and tools.